**Q: I'm in-house. Am I right that I can ignore matter workspaces when using `is-this-a-problem`?**

By default, yes. In this skill from the product-legal plugin of Anthropic's anthropics/claude-for-legal repository, matter workspaces, which keep context and outputs per legal matter, are disabled by default for in-house users. With `Enabled` set to `✗` under `## Matter workspaces` in the practice-level CLAUDE.md, the skill uses practice-level context. If workspaces are enabled and no matter is active, Claude is to ask you to run `/product-legal:matter-workspace switch <slug>` or say `practice-level`. Outputs for a matter are written to this folder:

```
~/.claude/plugins/config/claude-for-legal/product-legal/matters/<matter-slug>/
```

The skill also tells Claude never to read another matter's files unless `Cross-matter context` is `on`.